**Find-and-replace `X-Api-Key` with `Authorization` everywhere: safe?**

*That's my migration plan for Claude API `2026-10-21`. One spot deletes the key header so only our auth token is sent.*

That spot is the exception, so delete the code there. The SDKs for API version `2026-10-21` carry either credential, API key or authentication token, in `Authorization`. Renaming your removal would strip the token that you meant to send.

The removal is also unnecessary, since a client now holds one credential. What you do need to check is that the one it holds is the token. If you pass no credential in code while `ANTHROPIC_API_KEY` and `ANTHROPIC_AUTH_TOKEN` are both set, the client uses the key. The per-request header change applies to the Python, TypeScript, Go, PHP, and Ruby SDKs.